Thinking blocks, the encrypted records of Claude's reasoning, travel in both directions in a multi-turn Messages API conversation. The API returns them with a response, and the API user sends them back on each later exchange together with the system prompt, the tools, and the earlier messages. Resending all of these pieces gives Claude the full conversational context. People using Claude Code, Claude Cowork, or Claude.ai have nothing to manage, because those products handle thinking blocks for them.